# Code review: a client that answers calls from several threads

This review covers pseudocode for a Claude Managed Agents client (beta, header `managed-agents-2026-04-01`). The session has async tools, subagents and workflow runs. The client executes calls that wait on it for an answer.

```text
for each event on the primary thread's stream:
    if the event is a call that waits on us:
        start the call
        send the result
        crash if the response is 400
```

**The stream choice is right for discovering calls.** A subagent's call that waits on you reaches the primary thread's stream immediately. A result that the server writes for that call appears on the subagent's stream, however, so read that stream to see such results.

**Starting every call is a bug.** When the server closes a subagent's call, or you deny it, a copy of the error result also appears on the primary thread's stream. That copy can come before the call's own event. Record which calls have results, and skip any call that already has one. The copy isn't guaranteed: a call might get none if the subagent's thread is archived.

**Crashing on 400 is too harsh.** A workflow run's thread follows the subagent rules and adds two more, both of which close calls. When the server accepts the thread's result, it ends the thread's scripts and closes their calls, and a result that you send for such a call can return 400 once the thread is archived. A stop other than the budget fails the thread, ends its scripts and closes its open calls, even those that wait on you.

```text
for each event on the primary thread's stream:
    if the event is a result: mark that call as answered
    if the event is a call that waits on us and is not answered:
        start the call
        send the result
        on 400: check whether the thread was archived
```